An operations manager at a venture capital fund keeps a spreadsheet describing the software the team uses, and one column records any security certifications a vendor claims. An analyst has proposed adding the Papermark plugin to Claude, and the manager needs to fill in that column.

Papermark's listing in the Claude marketplace names two certifications. It states that Papermark is SOC 2 Type II and ISO 27001 certified. She can enter both and note that the claim comes from Papermark's own listing at claude.com/marketplace/plugins/papermark.

The statement is about Papermark, the product that the plugin connects Claude to. Papermark provides data rooms, which its listing describes as secure workspaces where deal teams manage important documents, and the listing says it is built for private equity, finance teams, venture capital and founders.